Suppose an engineer has a Linux host available for an MCP tunnel in Claude Enterprise, and a colleague at another company has a Kubernetes cluster. They follow different deployment routes that share one checkpoint, which is a test tool call. The engineer with the Linux host uses Docker Compose, and the colleague with the cluster uses Helm. Each tool brings its own convention to upgrade commands: the Compose commands run in the install's deployment directory, and the Helm commands use `values.yaml`.